While tidying an old shell script that fetches plugin release histories, a systems administrator at a design agency finds a header mentioning a beta and wonders whether deleting it will break anything.

The script calls List Plugin Versions in the Claude Plugins API. For that endpoint, the header `anthropic-beta: ce-plugins-2026-09-01` is accepted but not required, so he may keep it or drop it. If he drops it, the request must send the `anthropic-version` header, as this call does:

```bash
curl https://api.anthropic.com/v1/organizations/plugins/$PLUGIN_ID/versions \
    -H 'anthropic-version: 2026-10-21' \
    -H "Authorization: Bearer $ANTHROPIC_API_KEY"
```

So before removing the beta line he checks that `anthropic-version` is present. His agency is a Claude Enterprise organization, the only kind with access to the Plugins API; Claude Platform (Claude Console) organizations and organizations with HIPAA readiness enabled do not have it.